**Self-test: five short questions on self-hosted Managed Agents sandboxes**

Each question concerns Claude Managed Agents setups that run one self-hosted sandbox per session, including `cma-sandboxes`, Anthropic's Helm chart for Kubernetes.

**1. In which setup does the `ant` CLI claim work and then hand off to something you wrote?**
The spawn script. The CLI calls your script, and the script launches a sandbox on any platform. With the SDK poller, your code both claims work and launches the sandbox. With the Helm chart, Anthropic's dispatcher claims work and starts one pod per session on your cluster.

**2. An agent uses a memory store and a custom tool. Which of the two works in the chart's pods?**
Only the memory store, with the default sync settings. The pods run the `ant` CLI worker and don't support custom tools.

**3. With default settings, how many pods wait for new sessions on Amazon EKS, and when does an idle session's pod stop?**
Two pods wait (`sandbox.warmPoolSize`), and the pod stops after 30 idle minutes (`sandbox.idleTimeout`). Google Kubernetes Engine (GKE) is the one cluster type without the warm pool.

**4. A GKE cluster uses Cloud DNS together with NodeLocal DNSCache. What goes in the values file?**
The top-level setting `gke: {dns: cloudDns}`, the same as for Cloud DNS without the cache. Autopilot clusters use Cloud DNS, so they need it too. A kube-dns cluster without the cache needs no `gke` setting.

**5. Is Managed Agents generally available, and is it eligible for Zero Data Retention (ZDR)?**
It is in beta on the Claude API and Claude Platform on AWS (header `managed-agents-2026-04-01`). It isn't ZDR-eligible, except for self-hosted Managed Agents under Legacy ZDR. Transcripts persist until you delete them.